EDR sensor support in Claude Cowork is a beta that Anthropic announced on November 2, 2026. EDR stands for endpoint detection and response. Under the beta, admins can run their EDR sensor inside the virtual machine where Claude Cowork runs code on the user's computer. The announcement lists the product as Claude and the surface as Desktop.